**Q: Am I right that I can pause or delete my Zapier automations without leaving the Claude chat?**

Yes. The Zapier connector for Claude lets you list, check, pause, edit, or delete your automations from chat. Its Claude marketplace listing describes connection management as well: you can see which apps are connected, sign in to new ones, and choose which actions are enabled. If you find yourself asking for the same task again and again, you can save it as a Zapier skill; the listing's wording is "Save repeats as a Zapier skill."